**ZDR status of the quiet-agent progress-update pattern**

The quiet-agent progress-update pattern on Claude Platform counts tool-calling steps that show the user nothing and then asks Claude for a brief update. It is in beta, with the header `thinking-display-updates-2026-08-18`. For zero data retention (ZDR), its status is eligible. That status has an exception attached: restrictions apply to Covered Models, so eligibility should not be read as unconditional across every model.